Internal policies are rules that an organization may set for itself regarding usage of its Claude for Work plan, which is either a Team or an Enterprise plan. Members who want guidance on such policies should refer to the organization's Primary Owner, the person designated to manage members' Work accounts and all data associated with them.